For looking up state trial court cases, documents, rulings and verdicts, Claude can be given four tools with "search" names and four with "get" names. The first four are `Search-search_cases`, `Search-search_documents`, `Search-search_rulings` and `Search-search_verdicts`. The other four are `Search-get_case`, `Search-get_case_complaints`, `Search-get_document` and `Search-get_ruling`. All eight are part of the Search group of tools in Trellis, a plugin listed in the Claude marketplace.